**Keeping a `*` allowed domain entry beside a Claude Tag federated connection**

A `*` entry, or any allowed domain entry that also covers other hosts, can stay alongside a Claude Tag federated connection if you take two steps. First, apply the connection's bundle at the entry's scope or a narrower one. Second, remove the entry and add it again with the same settings, which makes the connection the older of the two. This matters because an entry that is narrower in scope, or older at the same scope, is used instead of the connection and attaches no token.